The doctor component of TinyFish, a web toolkit plugin in the Claude marketplace, diagnoses and repairs a TinyFish setup. It covers three areas: MCP (Model Context Protocol) registration, auth and connectivity. For the configuration checks, it runs the doctor that belongs to the TinyFish CLI, TinyFish's command-line interface. It is one of eight components included in the plugin.